Gathering context from several workbook locations at the same time, taking in more information at once so that critical dependencies are less likely to be missed, and iterating in real time are three gains that Anthropic's case study reports for Crunched's AI Excel analyst. They came, respectively, from the parallel tool calling, extended context window and low latency of Claude Sonnet 4.5. "Sonnet 4.5 is the best booster of our context searching system—it increased its range by a lot," said Crunched co-founder Michael Sakowski, referring to the component that finds the right information for each task.